Priya's Claude Code plugin lives in a subfolder of a larger codebase, and she wants outside contributors to find the exact place where its code is kept.

The `repository` field in `plugin.json`, the plugin's manifest, gives the source code location. The plugin-dev manifest reference allows two formats. The first is a URL string:

```json
{
  "repository": "https://github.com/user/plugin-name"
}
```

The second is a detailed object with `type`, `url` and `directory`:

```json
{
  "repository": {
    "type": "git",
    "url": "https://github.com/user/plugin-name.git",
    "directory": "packages/plugin-name"
  }
}
```

Priya chooses the object because its `directory` value lets her name the subfolder, as `"packages/plugin-name"` does in the example. The reference lists source code access, issue reporting, community contributions, and transparency and trust as the field's use cases.